Before approving a new tool for his team, an engineering manager wants to know what it really examines when it calls a code change risky. The tool is PagerDuty Pre-Commit Risk Score, a plugin made by PagerDuty, and its command is `/risk-score`.

The command does four things. It maps the code repository to a PagerDuty service. It checks for active incidents. It analyzes 90 days of incident history. It also identifies correlations between the areas being changed and the areas that have caused past incidents.

The assessment therefore draws on both present and past: incidents that are active now and a 90-day window of history, each set against the current code changes. The manager can tell his team that the plugin correlates their diff with PagerDuty incident history, and that running it requires a PagerDuty API key.